# Briefing: Synapse in the Claude marketplace

Synapse is a plugin listed in the Claude marketplace on claude.com. Its listing describes it in one line: "Synapse.org MCP server by Sage Bionetworks for collaborative research data management". That line names the kind of software, the organization behind it and the work it is meant for.

**Kind of software.** The plugin is an MCP server. MCP stands for Model Context Protocol, and an MCP server is a program that connects an AI model such as Claude to an outside service. For this plugin, the service named in the description is Synapse.org.

**Organization.** The listing credits the server to Sage Bionetworks. The marketplace page is on claude.com, while the server that it presents is by Sage Bionetworks.

**Purpose.** The stated use is collaborative research data management, meaning the management of research data by people who work on it together.

**Location.** The listing sits among the marketplace's plugins, at https://claude.com/marketplace/plugins/synapse. The page carries an "Add to Claude" link, which opens in a new tab.